On Monday the team behind a grocery delivery app upgraded its routing project in claude.ai. On Tuesday a deploy script, still holding the ID that was hard-coded months earlier, added a "holiday-rush" label without any error. The team's new work in the project doesn't carry the label.

The upgrade archived the classic project and created an upgraded project, with its own ID, in the new projects experience. The project tag endpoints (beta, header `ce-project-tags-2026-10-09`) accept both IDs, which is why nothing failed. A tag set with the classic ID after the upgrade stays on the classic project and doesn't reach the upgraded project, where new work runs.

The fix is to replace the hard-coded value with the upgraded project's ID, found in its claude.ai URL after `/project/` and before any question mark, and set the tag again.